# Four overgeneralizations about Claude models, corrected

Each claim below stretches a narrow October 2026 change further than it went.

**"Fast mode no longer needs a beta header."** That became true on October 15, 2026 for Claude Opus 5.5 only. Fast mode left research preview for that model, access requests ended, and the Start, Build, and Scale usage tiers received a default fast mode rate limit. Claude Opus 5.5 requests that still include `fast-mode-2026-02-01` keep working. Claude Opus 5 and Claude Opus 4.8 stayed in research preview, and fast mode requests to them must keep the header.

**"Fast mode came to all of Microsoft Foundry."** The October 15, 2026 addition to Claude in Microsoft Foundry carried two conditions: the model was Claude Opus 5.5, and the deployment was hosted on Azure.

**"Cache reads now cost $0.10 per million tokens."** The October 7, 2026 cut applied to Claude Sonnet 5.5, whose prompt cache reads dropped from $0.20 to $0.10 USD per million tokens. As a multiple of the base input price, that was a move from 0.1x to 0.05x. No single cache read figure holds for every model, and cache writes and other prices were unchanged.

**"Any model takes `between_tools`."** The value `thinking: {type: "between_tools"}` turns off up-front thinking, and acceptance is a per-model property. The Models API began reporting it on October 15, 2026 in `capabilities.thinking.types.between_tools`. Use `GET /v1/models` to survey models or `GET /v1/models/{model_id}` to check one, and send the setting only where the model is reported to accept it.